Extensions Track is one of the three types of Specification Enhancement Proposal (SEP) in the Model Context Protocol (MCP). Five proposals carry it, and all five are Final:

- SEP-1865 "MCP Apps - Interactive User Interfaces for MCP", created 2025-11-21
- SEP-2127 "MCP Server Cards - HTTP Server Discovery", created 2026-01-21
- SEP-2640 "Skills Extension", created 2026-04-23
- SEP-2663 "Tasks Extension", created 2026-04-27
- SEP-3415 "Events Extension", created 2026-10-05